Claude Managed Agents session data is stored by Anthropic, for each session, and it includes the session's prompts and responses. Enterprise Frontier Safeguards (EFS), the offering that lets an organization bring its own storage and do its own review, doesn't cover that data. This matters for workspaces that use EFS and meet the conditions for running Claude Managed Agents sessions.